A portfolio manager named Tomás gets a message on his phone whenever a company he follows crosses a threshold. When a colleague proposes bringing in "an agent", he asks how that would differ from what he already has.

His picture is a common one. The description of the Anthropic and Rogo webinar "Building Long-Running Agents for Finance with Rogo and Claude" says many teams still think of an agent as a watchlist alert that sends a notification. It sets long-running, event-based agents apart with three behaviours. They run in the background. They wake up when something happens. They carry work forward without someone prompting them.

For Tomás, the third behaviour marks the difference. His alert ends its job once the notification reaches him. A long-running, event-based agent, by the webinar's description, is woken by an event and then moves the work along with no prompt from him.